For monitoring community sentiment on Reddit, tracking discussions in real time or analyzing user behavior, one listing in the Claude marketplace puts forward its Claude Desktop plugin as a fit. The same listing adds market research and trend analysis, plus content discovery and curation. These five recommended uses belong to Reddit MCP Buddy.